An administrator might want a research team and a product team, both building with the Claude API, to have different member lists and different limits on spending and request rate. One Claude Console organization can accommodate both. It already has a default workspace, and the administrator adds one more workspace per team, each able to carry separate members and separate spend and rate limits. Splitting by environment works the same way.